# Worked Example: Opening a Close on a Xero Ledger

This hypothetical case follows the instructions that the month-end-prep skill in Anthropic's Small Business plugin gives Claude. An owner who keeps books in Xero, with two bank accounts, asks to close the month.

**Choosing the connection.** Two Xero entries are present: `small-business:xero`, which is unauthorized, and the owner's own live Xero connection. Under the "One connector, two registrations" rule in `shared/connector-neutrality.md`, Xero is connected, and the skill directs Claude to call the owner's entry. The "not connected or not authorised" fallback stays unused, because it applies only when no Xero entry works.

**Establishing the locale.** The business context in this case holds no currency, country or financial year end. The skill has Claude read them from Xero once, at the start of the close. Had the context already carried them, the reads would be unnecessary. Suppose the base currency comes back as AUD.

**Pulling the month.** Claude requests the month with one call for each of the two bank accounts and one call for each document type, meaning bills and invoices. Each read returns a page. If the bills response indicates that more results remain, the instruction is to keep paging until the response says there is no more. Treating the first page as the whole register is the mistake that the skill warns against.

**Writing amounts.** Every figure in the close packet carries the currency code and never a bare `$`, following `shared/currency-and-locale.md`. The Step 2 report of bank lines not yet matched to a document takes this form:

```
Unreconciled bank lines:   14 lines, AUD 6,240 across 2 accounts
```

Those lines are listed for the owner to reconcile in Xero before the close advances.